**My JuzPost connection in Claude dropped. Am I right that the setup skill handles reconnecting as well as the first connection?**

Yes. The setup skill in the JuzPost - Social Media Scheduler plugin for Claude both connects and reconnects JuzPost. Its marketplace description names four kinds of trouble with the JuzPost tools that it handles: sign-in, disconnected-connector, workspace and access problems. A dropped link to the plugin's Juzpost connector, which connects to www.juzpost.com, falls under that description. The setup skill has two further jobs: it picks the workspace, and it answers the question "what can JuzPost do". Drafting, scheduling and publishing posts are the work of the plugin's other skill, social-media-scheduler.